A business journalist writing a profile of voice AI startups needs to know who started one of them, when, and for what reason. For Hume AI, Anthropic's case study gives the answer. Alan Cowen founded the company in 2021 to advance the field of emotionally intelligent AI, after recognizing that the field needed more comprehensive data and research. Hume AI was founded to build AI systems optimized for human wellbeing. Cowen described the goal this way: "We want the AI to understand what frustrates and confuses you, because it understands your voice and not just what you're saying." He added that the AI can then learn from that and better understand a person's preferences.